**The CAM surface of Claude for Manufacturing**

Claude for Manufacturing is a plugin whose CAD work runs against Fusion. Its CAD adapter reference, `cad-adapter.md` in the `design-space-explore` skill, defines what any CAD backend must expose. For the CAM path of the `quote-build` skill, that surface has five operations.

*Create setup* takes a machine class, stock and a work coordinate system. One setup is made for each `setups` row of the geometry estimate, and stock-to-leave is set explicitly. *Create operation* takes a strategy, tool, geometry selection and feeds. `generateToolpath` starts generation, *read toolpath* returns points along the path for the geometry check, and `getMachiningTime` gives cycle time per operation.

Order matters at creation. Operations follow `op_seq` order because, according to the reference, Fusion's API cannot reorder them afterward. Other Fusion settings are similarly narrow. Chain side is controlled only through `isReverted`. A stock-contour slot cannot be cleared once set, and the setup's virtual stock cannot be selected as a boundary, so a script either sketches a circle for the boundary or sets `useStockContours = false`.

Before any operation is timed, its path is verified by geometry. Fusion's `isToolpathValid` says only that a path can be cut, and the reference reports that a path marked valid has cut the wrong region of a part. The points are therefore tested against the operation's intent: outside the boss for a profile, inside the pocket boundary for a pocket, within the hole radius for a bore. Each operation's record holds the points read, how many satisfy the intent, and pass or fail. A failed operation is fixed or dropped, never timed.

The time figure needs one correction. `getMachiningTime` ignores the tool-change time passed to it, so tool changes are added separately.